**Connection test errors: HTTP 400, HTTP 401 and host not found**

**Test connection** in Claude Desktop checks the link to Claude Platform on AWS, and its failures point to specific fields. HTTP 400 calls for checking that the workspace ID, which starts with `wrkspc_`, is complete. HTTP 401 calls for confirming that the key is current and that the region is the workspace's own region. When the host isn't found, the thing to verify is the spelling of the region, such as `us-west-2`.